**My reading of anthropics/commerce-agents is that the example verticals add their custom cards without changing the core packages. Have I got that right?**

You have. The repo contains seven vertical presentation extensions, which are UI components added beyond the built-in ones, and each keeps its types and its card inside its own vertical: travel, telecom or entertainment. Nothing is added to a core package for any of them. The travel itinerary extension, for example, sits at `examples/travel/api/itinerary.py`, and the entertainment venue map sits at `examples/entertainment/api/venue_map.py`. The telecom pair, `plan_matrix.py` and `plan_mix.py`, follows the same pattern under `examples/telecom/api/`.